**Q: I have a drawer full of Anthropic credentials: a workspace key, my personal key, an access token. Which of them can call the Rate Limits API?**

The Rate Limits API accepts three kinds of credential:

- A Console Admin API key.
- An access token with the `org:admin` scope.
- A personal or service account key scoped to the organization. Such a key has the permissions of its user or service account.

So your access token qualifies if it carries `org:admin`, and your personal key qualifies if it is scoped to the organization, acting with your own permissions. The workspace key is out: keys scoped to a single workspace, workspace keys included, don't work for these Admin API endpoints.